**Could Claude put a short summary of the platform's disclaimer at the bottom of my alts brief?**

The alts-brief skill rules that out. In Anthropic's Claude for Financial Advisors plugin, this skill keeps every platform's disclaimer, terms and disclosure text out of the brief, whether quoted, paraphrased or summarized. The same rule covers the disclosure pages of a statement or export that the advisor hands over. Claude is also told never to write disclaimer text itself and never to carry wording forward from another brief. A platform's terms are its own and change when it chooses, so the brief points to them and avoids keeping a copy that can go out of date.